`sub` identifies the person in a Claude sign-in, and it has a storage restriction in sign-up from a connector, a Claude Platform beta. The restriction applies when your authorization server treats a logged-in person as logged out and they then sign in with Claude as someone else. Don't store that `sub` on the account that the browser was already logged in to. You decide which account to use, but log the person in to it and name it on your permission screen.